Sumo Logic integrates with the Claude Compliance API, the interface through which security platforms receive Claude activity data. The integration carries activity logs from two products, Claude Enterprise and Claude Platform, into the Sumo Logic Intelligence Operations Platform. There, teams get real-time monitoring along with automated detection, investigation, and response. For Claude Platform, the Compliance API supplies activity feed events only, such as member and workspace changes, API key creation, and file downloads; prompts and model responses are not available.